**Troubleshooting a subagent that compacts no earlier than before**

A Claude Code subagent keeps compacting at the same point, although its frontmatter threshold is at least `100000` tokens. Compare that number with the auto-compact window the subagent would inherit without it: only a lower number brings compaction forward. Also check how you launched the agent. If `--agent` or the `agent` setting makes the entire session run as that subagent, the per-subagent threshold does nothing, and the session's own window is set separately. The field in question is `autoCompactWindow`, which needs v2.1.296 or later.